An MCP client that cannot poll has no way to subscribe to an event type offered only through polling, like this one:

```jsonc
"name": "email.received",
"delivery": ["poll"]
```

Under SEP-3415, the Final Events extension proposal of 2026-10-05 for Model Context Protocol revision `2026-07-28` onward, no single mode is required of a server. Each event type advertises at least one of `"poll"`, `"push"` and `"webhook"`, in any combination, and the client finds that list in the type's `delivery` field.